Google Business Profile, WordPress, Webflow, Wix, a Shopify blog, Slack, Discord and Whop can all receive a user's own published or scheduled posts, provided those accounts are connected. These eight destinations come in addition to social networks like LinkedIn, X and TikTok. The Claude marketplace plugin that supports them is Hermoso Social Scheduler.